Henrik, a platform engineer at a shipping startup on Claude Platform on AWS, wrote no model list and chose no starting model. A colleague asks who decided which model sits at the top of the menu.

In Claude Desktop on third-party (3P), when `inferenceModels` (the picker's model list) is unset, model discovery fills the picker from the provider, and no default model is set, three providers share a rule: the Claude API, Claude Platform on AWS, and Claude Models on Google Cloud (Anthropic managed). Their default is Claude Code's default model, and the picker lists it first. Anthropic's model catalog names that model. Where the app doesn't fetch the catalog, the copy that ships with the app names it.

Before Claude Desktop 19.28495.1, a device that the Enterprise Admin Console managed used the first discovered model instead. Other providers default to the first discovered model.